`running_` is a private `std::atomic<bool>` member of the `BotDelegate` class in the Zoom plugin's Linux session-join example for the Zoom Video SDK. It records whether the bot should keep running. The constructor initializes it to true, `isRunning()` returns its current value, and `stop()` sets it to false.

```cpp
public:
    BotDelegate() : running_(true) {}

    bool isRunning() const { return running_; }
    void stop() { running_ = false; }

private:
    std::atomic<bool> running_;
```